# Worked example: recovering a Slack decision from claude.ai

Priya is on a Team plan and is drafting a launch memo in claude.ai. She needs last week's decision from the #product-planning channel in Slack.

She first picks the right feature. Claude Tag, which an admin sets up once for a team, places Claude inside the Slack workspace. The Slack connector works in the other direction, letting Claude in claude.ai search Slack channels, direct messages, and files for context. Since Priya is writing in claude.ai, she wants the connector, which is available on Team and Enterprise plans. Her Slack admin has already installed the Claude app in Slack, and an Owner has enabled the connector for the organization.

**Connecting.** Priya opens claude.ai/customize/connectors, the **Connectors** part of the **Customize** page that also holds skills and plugins. She finds **Slack** and selects **Connect**. The button changes to **Disconnect**, which confirms success.

**Turning it on.** In her conversation she selects **+** at the lower left of the message box, selects **Connectors**, and turns on **Slack**.

**Asking.** She types:

> What did the team decide about the launch date in #product-planning last week?

Claude searches the workspace's channels, direct messages, and files and answers from what it finds. She follows with:

> Find the thread about the vendor contract renewal and summarize it

Later Priya looks in her claude.ai chat history for a conversation that she had started with Claude inside Slack. It isn't listed, because Slack and claude.ai each keep their own conversation history.